**Q: If I hand my slash command a 100 MB file during testing and it truncates or warns, that counts as a fail, right?**

No. In the File Reference Testing procedure (Level 5) from the testing-strategies reference of the plugin-dev plugin's command-development skill for Claude Code, truncating or warning can be reasonable behavior for the large-file case. The procedure runs the command on a single file, a missing file (which should get graceful error handling), two files together, and the large file, then deletes the test files:

```bash
echo "Test content" > /tmp/test-file.txt
echo "Second file" > /tmp/test-file-2.txt

> /my-command /tmp/test-file.txt
> /my-command /tmp/nonexistent.txt
> /my-command /tmp/test-file.txt /tmp/test-file-2.txt

dd if=/dev/zero of=/tmp/large-file.bin bs=1M count=100
> /my-command /tmp/large-file.bin

rm /tmp/test-file*.txt /tmp/large-file.bin
```

Lines starting with `>` are the slash command invocations.